**Two Go packages named `mcp`, and which one does what**

A Go program that gives an MCP server's tools to Claude through the beta tool runner imports two packages whose paths both end in `mcp`. One of them takes an alias:

```go
import (
    "github.com/anthropics/anthropic-sdk-go/v2/mcp"
    mcpsdk "github.com/modelcontextprotocol/go-sdk/mcp"
)
```

`mcpsdk` is the side that talks to the server. It builds a client from a name and version, and its `Connect` method returns a session:

```go
mcpClient := mcpsdk.NewClient(&mcpsdk.Implementation{Name: "my-app", Version: "1.0.0"}, nil)
session, err := mcpClient.Connect(ctx, &mcpsdk.CommandTransport{Command: exec.Command("mcp-server")}, nil)
if err != nil { log.Fatal(err) }
defer session.Close()
```

`mcp`, without an alias, belongs to Anthropic's Go SDK and has to be fetched first with `go get github.com/anthropics/anthropic-sdk-go/v2/mcp`. Its job is conversion. It makes each server tool usable by the tool runner, the beta SDK component that runs the tool use loop automatically, so the application should not translate tool schemas or results by hand.

The two packages meet in one loop, where the session lists the tools and `mcp.NewBetaTool` converts them:

```go
var tools []anthropic.BetaTool
for mcpTool, err := range session.Tools(ctx, nil) {
    if err != nil { log.Fatal(err) }
    tool, err := mcp.NewBetaTool(mcpTool, session)
    if err != nil { log.Fatal(err) }
    tools = append(tools, tool)
}
```

There are two error checks because there are two sources of error: the iterator yields one, and the conversion returns another.

This pairing applies when the application opens the MCP session itself. A remote server that the Claude API can reach has its own feature, the MCP Connector.